**On a phone, do the KPI cards from build-dashboard stack into one column like the charts?**

No, only the charts drop to a single column. The `/build-dashboard` skill in Anthropic's Data Analyst plugin has a responsive breakpoint at `@media (max-width: 768px)`. At that width or narrower, the row of KPI cards (headline-number tiles) becomes two columns, the chart row becomes one, and both the header and the filters stack vertically with `flex-direction: column`.

```css
@media (max-width: 768px) {
    .dashboard-header {
        flex-direction: column;
        align-items: flex-start;
    }

    .kpi-row {
        grid-template-columns: repeat(2, 1fr);
    }

    .chart-row {
        grid-template-columns: 1fr;
    }

    .filters {
        flex-direction: column;
        align-items: flex-start;
    }
}
```